**I've been reading about the Long-Horizon Coding Agent Demo, and I assumed the build plan is just a short paragraph describing the app idea. Is that enough?**

That undersells it. The README of Anthropic's archived Long-Horizon Coding Agent Demo calls `BUILD_PLAN.md` "the most important file," because it tells the agent exactly what to build. It asks for six parts. The project overview says what the app does and who it is for. The technology stack names the framework, build tools, styling and backend. The API specification lists endpoints with request/response schemas. Data models describe entities, relationships and database design, and the UI specification covers pages, components and layout. Test requirements state which tests to write and how to run them. For a complete example, read `prompts/canopy/BUILD_PLAN.md`, the plan for the default Canopy app.